**While exploring the `anthropic` Python package in a REPL, I found several attributes and modules that start with an underscore. Which ones are fair game for my code?**

Treat them as private unless Anthropic documents otherwise. In the Anthropic Python SDK, a leading `_` on a property, a method or a module marks it as private. One documented exception is `_request_id`, the property on objects returned by most methods, such as `client.messages.create()`, which the SDK sets from the `request-id` response header. That property is public despite its prefix, so `message._request_id` is fine to read. The exception doesn't extend to other underscore names that you come across, which stay private unless they are documented as public too.